The description of Lovable's Code with Claude session, "How Lovable vibecodes production software at scale", drew a contrast between two tasks. It argued that vibecoding a beautiful, working prototype "is easier than ever". Operating a platform that non-developers use to ship production software, it said, "is a different engineering problem". Fabian Hedin, Cofounder and CTO of Lovable, presented the session, which went through the systems Lovable built to run Claude reliably at consumer scale.